The `<use_parallel_tool_calls>` sample prompt raises the parallel tool calling success rate of Claude's latest models, already high without prompting, to about 100 percent. It asks for independent calls to go out together, for dependent calls to run in order, and for no guessed parameters.

```text
<use_parallel_tool_calls>
If you intend to call multiple tools and there are no dependencies between the tool
calls, make all of the independent tool calls in parallel. Prioritize calling tools
simultaneously whenever the actions can be done in parallel rather than sequentially.
For example, when reading 3 files, run 3 tool calls in parallel to read all 3 files into
context at the same time. Maximize use of parallel tool calls where possible to increase
speed and efficiency. However, if some tool calls depend on previous calls to inform
dependent values like the parameters, do NOT call these tools in parallel and instead
call them sequentially. Never use placeholders or guess missing parameters in tool
calls.
</use_parallel_tool_calls>
```